**`search_result` blocks are text-only**

A Claude API `search_result` block delivers citable content with a source and a title, and its `content` array accepts text blocks only. Images and other media are not supported inside it. The limit applies whether the block is sent directly in a user message or returned from a custom tool. It concerns what is nested within the search result: in a Messages API user message, an image block may still appear next to a `search_result` block as a separate entry.